Renders of Viktor's crowded market scene take far too long. The lighting artist suspects that some distant props carry much more detail than the shot shows, but clicking each one to check its density is slow.

With the Blender connector, Claude Desktop can inspect the open scene through Blender's Python API and compare each mesh's weight with its visibility:

```
For each mesh in the scene, report its polygon count alongside how large it appears in the active camera's final render. Sort by polygon count and flag anything that's heavy but small on screen.
```

The sorted report shows Viktor where the polygon budget goes relative to what the camera sees. Before asking, he starts the connection from inside Blender, which must be running on the same machine as Claude Desktop.